Picking a job for Claude to work on from a ranked list in Claude Code takes one message. You can answer in the cloud session with the number of the job you want. Users who have artifacts available can also click **Start** on a job in the linked artifact, then send the prepared message. The list itself is what Claude posts in the cloud session at the end of a `/big-bets` run, a public beta feature on some plans that organizations with the HIPAA configuration can't use.